More than any single efficiency gain, what matters most about expanding Claude to the field is the move away from top-down models toward locally led action and adaptive management. The reasoning is that country teams have the deepest contextual knowledge, and with Claude they can build on it and run their own analysis without waiting on the center. This is the view of Nayid Orozco, AI Solutions and Delivery Manager at the humanitarian organization Prosper Global.